**`loadRemoteControlHost()` and `readUsageStats()`**

`loadRemoteControlHost()` and `readUsageStats()` are two alpha functions in the TypeScript Agent SDK, each requiring v0.3.354 or later. `loadRemoteControlHost()` returns a set of functions that let your application serve local folders over Remote Control. `readUsageStats()` reads local transcripts and counts sessions, messages and tokens in the same way that Claude Code's `/stats` command does.